Apprentice electricians work through long practice sessions with a study tutor on Claude Haiku 5.5. Months ago, the backend was set up to clear Claude's thinking blocks as sessions grew. A new "rapid quiz" mode now asks for answers with no reasoning, and every quiz request fails with a 400 error while normal tutoring works.

The two settings conflict. Thinking block clearing can't be combined with turning off thinking, and a Messages API request that uses it with thinking off returns a 400 error. The quiz mode added `thinking={"type": "disabled"}`, a valid value for Claude Haiku 5.5 at `high` effort or lower, on top of a shared request builder that still applied the clearing.

There are two ways out. The quiz requests can leave out thinking block clearing, or they can keep thinking on and use lower effort for speed. The `block_binding` field of preserved thinking triggers the same error with thinking off.